**Sending a provider-specific parameter from Claude Code**

When a model provider accepts a request parameter that Claude Code has no direct option for, the parameter can still be added to the request body. Write it as a JSON object and assign that object to the environment variable `CLAUDE_CODE_EXTRA_BODY`. Its keys are merged in at the top level of model request bodies. The merge is not universal: certain requests made outside the conversation, `/model` checks among them, go out without the extra fields.